A software company gives its coding agents access to repositories, credentials, and an internal deployment system. The platform team is debating whether to assign someone to read every session history on their self-hosted Claude Managed Agents server.

Risk detection, in which Claude reviews agent sessions daily, suits this case. It is a good fit in three situations:

- Agents work with code, credentials, or internal systems. Risk detection can show when an agent misuses that access, so nobody has to read every session history.
- The team wants to know how to fix a risk. Each finding includes a recommended fix.
- The team wants to stop an agent that keeps taking risky actions. Risk detection can pause agents automatically.

The coding agents meet the first condition directly, so the team can turn on risk detection for them and run a first check.